`fallbacks` cannot share a Claude Messages API request with three other features. They are batch processing, a fallback credit token, and the client-side fallback middleware. The field configures server-side fallback, the beta feature that has the API retry a refused request on another model within one call. A request that relies on any of the three has to leave `fallbacks` out.